To tell whether a Managed Agents agent has been archived, read `archived_at` on the agent object: null means it is not archived, and a date-time gives the moment of archiving. Code that parses the response of the Claude API's beta Create Agent call (`POST /v1/agents`, sent with `managed-agents-2026-04-01` in `anthropic-beta`) should also expect null in `description` and `system`, which otherwise hold strings. The RFC 3339 timestamp is found in `created_at`, and the map of string values is `metadata`.

```json
{"archived_at": null, "description": null, "system": null, "metadata": {}}
```